Museum visitors ask an audio-guide app about a painting, and the Java backend streams Claude's answer back. To store each answer, the developer keeps a `StringBuilder` and appends every delta, the small text fragment that arrives in a stream event.

That bookkeeping is unnecessary in the Anthropic Java SDK. The helper `com.anthropic.helpers.MessageAccumulator` takes the stream events and builds the final message from them:

```java
MessageAccumulator accumulator = MessageAccumulator.create();
try (StreamResponse<RawMessageStreamEvent> streamResponse = client.messages().createStreaming(params)) {
    streamResponse.stream().forEach(accumulator::accumulate);
}
Message message = accumulator.message();
```

The final call throws unless the stream was read to its end. If the guide later streams through `client.beta().messages()`, the accumulator to use there is `BetaMessageAccumulator`.